**Claude for Outlook says some of my writing data couldn't be deleted. Fix?**

Close the add-in, reopen it, and select "Delete what Claude has learned about my writing" again under "Writing style" in the settings.

The message appears when you delete before Office has told the add-in which user is signed in. Without that information, Claude for Outlook cannot tell whether data stored under an earlier Office identity belongs to you. If that earlier identity has data, the add-in leaves it in place and reports that some of the data could not be deleted.